For finding tickets and exploring live events from within Claude, three tools are listed on the Claude marketplace: `event_search`, `fetch_listings` and `highlight_listing`. All three belong to StubHub, whose marketplace page shows them under the heading Tools, beneath its description of real-time access to ticket availability, pricing and view quality.